The containerized gateway of the openshell-policy quickstart, in Anthropic's claude-quickstarts repository, is an NVIDIA OpenShell gateway that runs in Docker and is started with `make gateway-up`. It has its own ports, its own compose project and its own sandbox label. As a result, it can run beside another OpenShell gateway on the same Docker engine.